If an update to Zoom's Linux Meeting SDK makes a field such as `app_privilege_token` mandatory, the remedy is to put it in the bot's config. If an update respells a constant, as when `SDKERR_NORECORDINGINPROCESS` turns into `SDKERR_NO_RECORDING_IN_PROCESS`, the remedy is a mapping from the old name to the new one. These cases are labeled "New required field" and "Enum value rename" in the breaking-changes table of the Meeting SDK Linux scenarios guide, which belongs to the partner-built Zoom plugin in anthropics/knowledge-work-plugins.